**Using a bootstrap server when there is no MDM**

An organization may operate a bootstrap server, an HTTPS endpoint that hands each user a configuration for Claude Desktop on third-party (3P) at sign-in, yet have no MDM to deliver the bootstrap keys to devices. Its administrator can put just those keys in a small file and give it to users, and the server provides the remaining settings once a user has signed in. Each user opens **Developer → Configure Third-Party Inference…** in Claude Desktop and loads the file with **Import configuration**.